**CrowdSec skill for Claude: supported environments**

The CrowdSec skill for Claude, listed as a plugin in the Claude marketplace, lets users install, configure, manage and debug the CrowdSec Security Engine directly from the terminal. It works across three kinds of environment: bare-metal/systemd, Docker and Kubernetes. A user whose engine runs in Docker and a user whose engine runs on a Kubernetes cluster therefore rely on the same skill.